**`/proc/<pid>/cgroup` for a Claude Code self-hosted runner**

`/proc/<pid>/cgroup` tells you where a Claude Code self-hosted runner's cgroup directory is, the place that holds its process and thread counts. Get the runner's process ID on the host, not inside the container, for example with `ps`, then read the file:

* A line contains `:pids:`: the host uses cgroup v1, and the directory is `/sys/fs/cgroup/pids` plus the text after `:pids:`.
* The only line starts with `0::`: the host uses cgroup v2, and the directory is `/sys/fs/cgroup` plus the text after `0::`.

Runners execute cloud sessions in self-hosted environments, in public beta on Team and Enterprise plans.